# Briefing: how regulatory exposure gets missed

Anthropic's claude-for-legal repository includes an AI Governance plugin whose `aia-generation` skill writes AI impact assessments. The skill names several ways an assessment can overlook law that applies, and it gives Claude an instruction for each.

The first concerns geography and use. The plugin stores a regulatory footprint, the list of regimes captured during its first-run interview. In the skill's illustration, that list holds the EU AI Act, GDPR and NYC Local Law 144, and the system is a hiring tool headed for Illinois and Colorado. With no entry for either state, a pass over the list leaves out Illinois AIVIA, the deployer obligations of the Colorado AI Act, and BIPA implications of any biometric component, and nothing signals the gap. The remedy is to re-derive the applicable regimes.

Timing is the second. A footprint may have been written before a regime that now matters existed or took effect. When re-derivation turns up such a regime, Claude is to flag it in the recommendation section, cite the authority and recommend that the footprint be updated.

A third is the assumption that a tool used only inside the company escapes regulation. The skill warns against it on the ground that most regimes treat employee data as personal data and employee monitoring as consequential, and it calls for verifying the specific rule.

Finally, classification follows each regime's own terms. Claude researches the regime's tier taxonomy (prohibited / high-risk / limited / minimal, or its equivalent) and the criteria for every tier, with pinpoint citations to primary sources. The system's function, affected parties and decision consequentiality determine where it lands. Even a possible match with a prohibited practice is handled as critical and flagged at once.